Twenty is the most problem lines Claude Code shows for one invalid `--agents` configuration. A long list can arise when subagent definitions parse as JSON but don't match the schema for CLI-defined subagents, since that check prints a line for each problem. Anything beyond the twentieth line is left unprinted, and Claude Code puts `…and N more` in place of the remainder.